**Parsing `updates` on `platform_telemetry_destination_updated`. What does one entry look like?**

In the Compliance API activity feed (`GET /v1/compliance/activities`), each object in that array has three fields. The `type` field names the telemetry destination field that changed and takes one of five values: `endpoint_url`, `traces_content_mode`, `traces_endpoint_url`, `workspaces` or `unspecified`. The other two, `previous_value` and `current_value`, are strings holding the value before and after the change.

An update that switched a destination from covering every workspace to covering only the listed ones would produce this entry:

```json
{
  "type": "workspaces",
  "previous_value": "all",
  "current_value": "include"
}
```

Have your parser accept `unspecified` along with the four named fields, since it is a valid `type` value.